**What is the Local Falcon thing in the Claude marketplace, and what does it hook up to?**

Local Falcon is a plugin listed in the Claude marketplace. Technically it is an MCP server for the Local Falcon AI Visibility and local SEO platform, where SEO means search engine optimization. Adding it connects Claude to your own Local Falcon account. The purpose of that connection, as the marketplace listing puts it, is to track how businesses appear in two places: AI search results and traditional map platforms. The listing describes the plugin as a way to monitor and improve visibility on both.